**Q: This is my first time installing self-hosted Claude Managed Agents sandboxes with Helm. If I mistype something in my settings file, will it be silently ignored?**

It won't. Helm checks the `cma-sandboxes` chart's settings file before it sends anything to the cluster, and stops with a message naming the setting to fix. Among the things it refuses:

- an unknown setting, which includes a misspelled name
- a missing `platform`
- an empty `image.registry`
- one image's digest without the other's
- an `egress.cmaServer` that names no location, or more than one
- an empty `egress.clusterCIDRs`, unless `egress.clusterIsPrivate` is `true`

The last check keeps the cluster's API endpoint from being left reachable by omission. With the GKE-only `egress.mode: fqdnGke`, that list may stay empty.